An object whose `type` is `"federation_rule_workspace"` represents one workspace enablement of a federation rule in the Claude API. Alongside `type`, it has `workspace_id`, `workspace_name`, `federation_rule_id`, `created_by_actor_id` and `created_at`, the last being a timestamp such as `2024-10-30T23:58:27.427722Z`. Items with these six fields fill the `data` array in the example 200 response of List Federation Rule Workspaces.